**Code that answers tool calls has to outlast the pause**

A custom tool call or a confirmation request pauses a session, and only your code can answer it. A reader that hangs up at every pause, as the hosted Session event stream guide's first example does, is a poor base on a self-hosted Claude Managed Agents server. This Python SDK loop leaves on `session.status_idle` only if the stop reason is something other than `requires_action`:

```python
import os

from anthropic import Anthropic

client = Anthropic()
with client.beta.sessions.events.stream(os.environ["SESSION_ID"]) as stream:
    for event in stream:
        match event.type:
            case "session.status_idle":
                if event.stop_reason.type != "requires_action":
                    break
            case "session.status_terminated":
                break
```